**When Claude's role can be switched on Bedrock**

An application using Claude on Amazon Bedrock may want different role instructions at different times. The point at which it can switch them is the boundary between one request and the next: a later `converse` call may send new instructions. There is no way to swap them midway through one `messages` list, the list that holds the conversation for a request. The setting that follows this rule is the top-level `system` parameter, which carries the system prompt.